Three models and three platforms were named on July 15, 2026 for a feature whose earlier availability notes needed correcting. Developers could use it with Claude Opus 4.8, Claude Fable 5, or Claude Mythos 5, whether they reached the model through Claude Models on Google Cloud (Google managed), Claude in Amazon Bedrock, or the Claude API, and they did not have to send a beta header. The feature was mid-conversation system messages.